**Sensitivity label blocking refuses some content without a blocked label**

Sensitivity label blocking, in beta for Claude Enterprise plans, also blocks content when Claude can't determine its Microsoft Purview label. For a refused file, check whether it is encrypted, password-protected, or damaged. Check too that the SharePoint and Purview settings are on, such as co-authoring for files with sensitivity labels and PDF support. OneNote, Loop, and Whiteboard items are always refused while the list has a label. Claude also can't replace a file's content when Microsoft reports any label on it.